**We run several Claude models. Which of them work with fallback credit tokens?**

*Our router sends traffic to Sonnet, Opus and Fable models. I assumed that the credit-on-refusal beta was limited to Opus.*

It covers more than Opus. Fallback credit redemption, a beta in which a refused Claude request can return a token for a retry on another model, lists ten supported models:

- Fable: `claude-fable-5-2`, `claude-fable-5-1`, `claude-fable-5`
- Mythos: `claude-mythos-5-2`, `claude-mythos-5-1`
- Opus: `claude-opus-5-6`, `claude-opus-5-5`, `claude-opus-5`
- Sonnet: `claude-sonnet-5-6`, `claude-sonnet-5-5`

Model support is only one of the conditions for getting a token. If the model that refused doesn't support fallback credit, `stop_details.fallback_credit_token` is `null`. The retry also has to go to a permitted fallback model for that refusal, or the outcome reports `invalid_target_model`.